**Q: I keep hearing that Claude can make "artifacts." What is one, in plain terms?**

An artifact is whatever Claude produces that you would show to another person. That covers a wide range: a design, a slide deck, a document, a code snippet, a single-page website, an image, a diagram or flowchart, a dashboard, or a small interactive tool.

The result doesn't sit inside the chat thread. It appears in a window of its own next to the conversation. From there you can edit it, return to it later, and share it with other people. If you ask Claude for a one-page website or a flowchart of your hiring process, the thing that opens beside the chat is the artifact.